**The `Server` constructor for a Claude Code channel with permission relay**

`new Server(...)` from the TypeScript package `@modelcontextprotocol/sdk` defines a channel, an MCP server that pushes events into Claude Code. The `'claude/channel/permission': {}` entry opts in to permission relay, and the server then connects over stdio. Declare that entry only if the channel authenticates senders, since anyone able to reply can approve or deny tool use. Channels are in research preview; Team and Enterprise organizations must enable them.

```ts
const mcp = new Server(
  { name: 'webhook', version: '0.0.1' },
  {
    capabilities: {
      experimental: { 'claude/channel': {}, 'claude/channel/permission': {} },
      tools: {},
    },
    instructions: '...',
  },
)

await mcp.connect(new StdioServerTransport())
```